**Verified review for Claude connectors**

Verified review is the closer examination behind the Verified label in Claude's Connectors Directory. It is higher touch and slower than the default path to a Community listing, and reviewers run a functional test of each tool. Developers can't apply for it separately. Anthropic may escalate listings that are flagged as highly useful to Claude users to Verified review, and that escalation is assessed automatically.